**Two answers to "what is this account for?"**

A developer at a freight brokerage is connecting the company's AWS account to its Anthropic organization. She has granted access in AWS and expects to be finished, but a screen wants to know how the account gets used.

That screen is part of linking a cloud account in Anthropic's Verification Portal at portal.anthropic.com. For an AWS account or a Google Cloud project, the portal can ask what the account is used for, before you click **Verify**. It offers two answers: **Internal use** and **Customer use**.

The brokerage's account runs a coding helper for its own engineers, so she selects **Internal use**. If the account powered the load-tracking app that shippers use, **Customer use** would fit. A company with both uses keeps them in separate accounts.